**Dropping an obsolete entry from agent memory**

Once a project convention no longer applies, its entry can be taken out of the Claude Managed Agents memory store (beta storage that agents keep between sessions). Removal affects the live memory and does not erase its history, because the memory versions recorded for earlier changes are not deleted with it. In Python, pass the ID of the memory (`mem.id`) and the ID of its store (`store.id`) to `memories.delete()`:

```python
client.beta.memory_stores.memories.delete(mem.id, memory_store_id=store.id)
```